`GET /v1/organizations/rate_limits` is the List Organization Rate Limits endpoint of the Claude API. A request to it lists the rate limits that apply to the Messages API for your organization. The method is GET, and the path sits under the `/v1/organizations/` prefix.

```
GET /v1/organizations/rate_limits
```